Suppose you want Claude to explain quantum computing in one sentence, and you are working in Python on Google Cloud's Vertex AI. You put the question in a user message, allow up to 1000 tokens for the reply, and choose a model such as `claude-haiku-4-5@20251001`, kept in a variable called `model`. With `client` holding an `AnthropicVertex` instance from the Anthropic Python SDK, the function that sends all of this is `client.messages.create`:

```python
message = client.messages.create(
    model=model,
    max_tokens=1000,
    messages=[
        {
            "role": "user",
            "content": "What is quantum computing? Answer in one sentence"
        }
    ]
)
```